A marketing analyst finds that the browser built into Claude Desktop is turned off in chat. The week before, her administrator blocked outside websites for the company's developers with this managed setting:

```json
{ "disableBrowserExternalNavigation": true }
```

The two events are connected. Setting `disableBrowserExternalNavigation` or `browserExternalPageTools` also restricts Desktop's built-in browser in chat and in local, full VM sandbox and remote Cowork sessions. Claude Desktop reads these two keys itself, separately from Claude Code, from the admin console or from the machine's Claude Code MDM policy or managed settings file.

The effects differ. In Cowork and chat, `disableBrowserExternalNavigation` set to the JSON boolean `true` turns the built-in browser off. With `browserExternalPageTools` set to `"disabled"`, Claude can't use its tools on pages in that browser, including localhost pages. An administrator on a Team or Enterprise plan should expect either key to affect more than the Code tab.